**Is Claude Managed Agents limited to the newest models? I'd like to keep using `claude-sonnet-4-6`, and maybe a Haiku model for lighter jobs.**

It is not limited to the newest ones. Claude Managed Agents (beta) supports `claude-sonnet-4-6`, and two Haiku models are supported as well. These are the supported model IDs, grouped by family:

- **Fable:** `claude-fable-5-2`, `claude-fable-5-1`, `claude-fable-5`
- **Mythos:** `claude-mythos-5-2`, `claude-mythos-5-1`, `claude-mythos-5`, `claude-mythos-preview`
- **Opus:** `claude-opus-5-6`, `claude-opus-5-5`, `claude-opus-5`, `claude-opus-4-8`, `claude-opus-4-7`, `claude-opus-4-6`, `claude-opus-4-5-20251101`
- **Sonnet:** `claude-sonnet-5-6`, `claude-sonnet-5-5`, `claude-sonnet-5`, `claude-sonnet-4-6`
- **Haiku:** `claude-haiku-5-5`, `claude-haiku-4-5-20251001`

Two of the IDs carry a date suffix, `claude-haiku-4-5-20251001` and `claude-opus-4-5-20251101`, so copy those in full.